**A handoff conversation about closing out an incident in Claude Enterprise**

Priya was leaving her shift, and Tom was taking over an open incident in their Claude Enterprise organization.

**Tom:** What has been done for the responder so far?

**Priya:** Three of the four steps. After our incident system cleared the raise, I recorded her cap, raised it through the Spend Limits API, and added her to the incident-responders group. The last step is yours: undo both changes once the incident is marked closed.

**Tom:** Why a group?

**Priya:** She needed broader access. We provisioned that group in advance with a custom role that grants it, and people stay in it only while an incident runs. This was the Python SDK call:

```python
member = client.beta.organization.rbac_groups.members.add(
    "rbac_group_01UvWxYzAbCdEfGhIjKlMn", user_id="user_01AbCdEfGh"
)
```

The group ID is positional, and `member` comes back with `user_id` and `rbac_group_id`. You remove her with `DELETE /v1/organizations/rbac_groups/{rbac_group_id}/members/{user_id}`.

**Tom:** And for the cap, I write the old number back?

**Priya:** That would be right if she'd had her own per-user override before. She didn't, so delete the one I created, using `DELETE /v1/organizations/spend_limits/{spend_limit_id}`. Your Enterprise Admin API key needs `write:spend_limits` for that.

**Tom:** What limits her afterward?

**Priya:** Whatever she inherits, which is her group, seat-tier or organization default. We have an organization default, so she's covered. Without a default at any level, she would end up with unlimited spend.